**What can't Claude fast mode be combined with? We have a Priority Tier commitment and some overnight bulk processing.**

Both of those are excluded. Fast mode is not available with a Priority Tier commitment, and it is not available with the Batch API.

Fast mode is the premium-priced option that gives up to 2.5x higher output tokens per second on supported Claude models, such as Claude Opus 5.5 on the Claude API. You opt in by setting `speed: "fast"` on a Messages API request, or on the agent's model object in Managed Agents. It is compatible with streaming, where the speed gain is most visible. If your overnight work runs through the Batch API, plan it without fast mode.